Lines of code, age and criticality are the items that a basic legacy inventory covers. When an organization has such an inventory but no sophisticated return-on-investment (ROI) analysis, and when people still check most translations by hand despite some help from automated conversion tools, it matches the second of four maturity levels. Anthropic's code modernization playbook labels that level Planned in its example maturity model.